A project stored under `/mnt/c/` is on the Windows filesystem, and searching it with Claude Code through WSL means working across file systems, where disk reads are penalized. The result may be slow searches or missing matches. Where you're able to relocate the project, put it under `/home/` instead, which is the Linux filesystem.